**`allowed-tools` in a Claude Code skill**

`allowed-tools` is a field in the frontmatter of a Claude Code skill, which is a `SKILL.md` file of instructions. When you or Claude invoke the skill, Claude can use the tools listed in that field without prompting you for approval. The grant is temporary. In the main conversation, it clears when you send a message after the turn that invoked the skill has ended. For approval that covers the whole session, add allow rules to your permission settings instead.